**Postmortem: a backup job that could not back up Claude Files API uploads**

*Summary.* A team wrote a Python job (Anthropic SDK 0.124.0 or later, `client.files`, no beta header) to mirror everything in the Files API to local disk. The Files API stores files so that Messages API requests can reference them by `file_id`. The job rested on two wrong assumptions.

*Finding 1: the job saw only part of the store.* It read `client.files.list().data`, which is the first page alone. Iterating the result directly makes the SDK paginate through every page, so the corrected inventory has no paging code at all:

```python
for f in client.files.list():
    print(f"{f.id}: {f.filename} ({f.size_bytes} bytes)")
```

*Finding 2: most of the files were never downloadable.* The team had uploaded them itself, and user-uploaded files cannot be fetched back. `client.files.download` works only for files that the code execution tool or skills created.

*What changed.* The originals of all uploads are now kept in the team's own storage. The job was narrowed to generated files, and it saves each one like this:

```python
file_content = client.files.download("file_011CNha8iCJcU1wXNR6q4V8w")
file_content.write_to_file("output.txt")
```

*A smaller slip caught in review.* One branch wanted a generated report as a string and wrote `file_content.text` without parentheses. On this object `text` and `read` are both methods. The options are:

| Goal | Call |
|---|---|
| Save to disk | `file_content.write_to_file(path)` |
| Bytes in memory | `file_content.read()` |
| Text in memory | `file_content.text()` |

*Scope note.* The Files API is not available on Amazon Bedrock or Google Vertex AI, so the job has nothing to do for workloads on those platforms.